**`ant beta:bedrock:sessions connect`**

`ant beta:bedrock:sessions connect` attaches to a session on Amazon Bedrock from `ant`, the official Claude Platform CLI. On Bedrock it takes the place of `ant beta:sessions connect`. As one of the `beta:bedrock:*` commands, it is meant for use with Bedrock selected through `ANTHROPIC_BEDROCK_REGION` or `--bedrock-region`.

```sh
ant beta:bedrock:sessions connect
```